The `journal-entry-prep` skill in Anthropic's Finance & Accounting plugin counts round-number estimates among the common journal entry errors to check for, describing them as "Suspiciously round amounts that may not reflect actual calculations". It also lists incorrect FX rates, where FX stands for foreign exchange. That error covers foreign currency entries that use the wrong exchange rate or the wrong date.